**How much text an uploaded plugin can contain (Claude Desktop on 3P)**

A plugin that a user uploads to Claude Desktop on third-party (3P) can hold up to 3.2 MB of text from version 20.12914.0. From 20.10192.0 until that version, the ceiling is 1 MB, falling to 400 KB when the organization's model list lacks a model that allows larger skills, such as Claude Sonnet 5.5. Each text file must also stay under about 1 MB, or under about 400 KB when the list lacks such a model. These caps belong to skill scanning, the check for malicious skills and plugins, and apply while an administrator has it turned on.